**Misconfiguration surfaces in your application**

Enable a member (a browser action) that your driver class doesn't implement, without overriding `execute`, and you have a configuration error. Mistakes of that kind, misusing the SDK in the middle of a call, and calling a closed toolset all share one exception in the beta browser toolset of the Python and TypeScript SDKs. Neither the tool runner nor `tool_result` (TypeScript: `toolResult`) intercepts it, so the code that invoked them receives it. That exception is `ToolsetUsageError`.